**Claude for Legal only does something when a person types a command, correct? Nothing scheduled?**

That is mistaken. Claude for Legal, the anthropics/claude-for-legal repository, includes managed-agent cookbooks for what its README calls "the scheduled, eyes-on-the-feed workflows." Five are named: renewal watcher, docket watcher, regulatory feed monitor, diligence grid and launch radar. The README's agent table shows the same distinction. Some agents list a slash command, while others are marked "scheduled agent." Renewal Watcher in the `commercial-legal` plugin is one of the scheduled ones, and it scans the contract register for cancel-by and renewal deadlines.